Automating up to 90% of support tickets with AI agents, while drawing revenue and business intelligence from a department usually treated as a cost, is the result Anthropic's case study credits to a small software company located in Europe. A former engineering leader at Uber founded it, and it uses Claude in Amazon Bedrock to power those agents. The company is Kodif, which offers a platform for customer support automation.